**Q: I care about prompt cache hits on long agent runs. Won't old reminder messages cluttering the history hurt me? I was going to filter them out before each call.**

**A:** Filtering is the thing to avoid. A turn-scoped system message (`"clear_at": "next_user_message"`, beta `mid-conversation-system-clear-at-2026-08-21` on the Claude API) stops applying by itself when the next user message arrives, so no cleanup is required. Leaving each sent reminder in `messages` is what lets the prompt cache go on matching, and it keeps the thinking blocks that come later valid. Anthropic's Python example for quiet agents only ever appends. Reminders stay where they were added, and each assistant turn is stored whole:

```python
messages.append({"role": "assistant", "content": response.content})
```